**Scope of the srt Windows exclusion list**

The exclusion list of Anthropic Sandbox Runtime (srt) on Windows (alpha) covers known stores, which the profile read grant keeps away from sandboxed commands. `AppData` holds the data of every application the user runs, but an application's directory there is not readable unless the list of readable directories names it or the user adds it. As a result, an exclusion is needed only for a store that lies inside a readable directory.